**Two ways to run Reader Testing in the doc-coauthoring skill**

Reader Testing is Stage 3 of the doc-coauthoring skill that Anthropic publishes in its anthropics/skills GitHub repository. The stage puts the document before "Reader Claude", a fresh Claude instance with no context bleed from the authoring conversation. The aim is to catch blind spots, meaning things that make sense to the authors but might confuse other people. The skill describes two approaches, and the choice depends on whether sub-agents are available.

| | Sub-agents available | No sub-agents |
|---|---|---|
| Example environment | Claude Code | claude.ai web interface |
| Who runs the test | Claude, without user involvement | The user, manually |
| Questions | 5-10 that readers would realistically ask | 5-10 that readers would realistically ask |
| How Reader Claude gets the document | Each sub-agent receives just the document content and one question | The user opens a fresh conversation at https://claude.ai and pastes or shares the document, or gives the link if using a shared doc platform with connectors enabled |
| Extra checks | A sub-agent looks for ambiguity, false assumptions and contradictions | The user asks three further questions |
| How results return | Claude summarizes what Reader Claude got right or wrong | Claude asks the user what Reader Claude got wrong or struggled with |

The three further questions in the manual approach are:

- "What in this doc might be ambiguous or unclear to readers?"
- "What knowledge or context does this doc assume readers already have?"
- "Are there any internal contradictions or inconsistencies?"

Both approaches handle problems by looping back to refinement for the problematic sections. In the sub-agent approach, the skill has Claude list the specific issues found and state its intention to fix those gaps before returning to refinement.